**Turning on automatic approval of OpenShell proposals**

By default, NVIDIA OpenShell leaves policy proposals for a human to review, because the approval mode is `"manual"` until a reviewer opts in. To enable auto-approval for a single sandbox, a reviewer runs:

```
openshell settings set <name> proposal_approval_mode auto
```

For the whole fleet, the gateway-scoped form is:

```
openshell settings set --global proposal_approval_mode auto
```

If a value exists at each scope, the gateway value takes precedence over the sandbox one. Both commands write the `proposal_approval_mode` setting described in OpenShell's v0.1.2 policy advisor guide.